**Q: Moving our Claude PDF app to Amazon Bedrock. It references uploaded files by `file_id` today. Will that carry over?**

No. Amazon Bedrock takes PDFs as base64 sources only, so the document has to be encoded and sent as data in place of a Files API `file_id` reference. PDF support itself is available there for all Claude models, through both the Messages API and Managed Agents, and the base64 condition applies to both.

For a Messages API request, this Python builds the `document` block from a local file:

```python
import base64

with open("document.pdf", "rb") as f:
    pdf_data = base64.standard_b64encode(f.read()).decode("utf-8")

document_block = {
    "type": "document",
    "source": {
        "type": "base64",
        "media_type": "application/pdf",
        "data": pdf_data,
    },
}
```